Exactly one exception exists to the rule that the product interfaces of Claude Teams and Claude Enterprise cannot be used under zero data retention (ZDR). It is limited to qualified Claude Enterprise accounts, it takes a separate enablement step by Anthropic, and it is not part of the Legacy ZDR arrangement. That exception is Claude Code on Claude Enterprise, which comes with a ZDR offering of its own.